**Does data retention really decide whether a request runs?**

*I always thought retention was an account setting with no effect on API calls. Is that still true for Claude Opus 5.6?*

No. Claude Opus 5.5 had no retention requirement, but Claude Opus 5.6 requires 30-day data retention. The exception is an organization that is eligible to use this model with zero data retention (ZDR).

A request that misses the requirement fails, and the status code depends on the platform. The Claude API returns a 400 error. Claude Models on Google Cloud (Google managed) returns a 403 error until you turn on data sharing. Anyone on Legacy ZDR or a cloud platform should find out whether retention has to be turned on before changing the model.